**Reading the `user_profile_id` = `null` row correctly**

The `null` row of a usage report grouped by `user_profile_id` holds usage that named no end customer's user profile. It also counts usage that isn't a request, such as code execution container time; group by `product` too and ignore rows whose `product` is `null`. If it is the only row, the report might be omitting your profiles, so use other checks: your logs, code path tests, the Console **Logs** page, or your account team. The report comes from the beta Usage and Cost Analytics API, on the Claude API and Claude Models on Google Cloud (Anthropic managed).